**Q: JSON parse error on `content[0].text` in my MCP app widget. Oversized result?**

Probably, yes. The payload-budgeting reference of the `build-mcp-app` skill (mcp-server-dev plugin, anthropics/claude-plugins-official) lists this exact symptom. When a widget, the interactive UI that an MCP app renders in chat, shows a JSON parse error on `content[0].text`, the likely cause is a tool result over the host's cap. The host, such as claude.ai or Claude Desktop, swapped the result for a file-pointer string, so the widget is parsing that string instead of your JSON. Those two hosts truncate at roughly 150,000 characters, which gives you a number to compare your result's length against.